**What got added to the Claude Security plugin in late November 2026?**

Anthropic's changelog entry of Nov 24, 2026 announced three capabilities for the Claude Security plugin for Claude Code, all in beta. The first is triage: the plugin works through a list of findings that you already have. The second is analysis of a repository's attack surface. The third is review of pull requests in GitHub Actions, which runs through the plugin's own GitHub Action. Anthropic labeled the whole release as beta, so the label applies to triage, attack surface analysis and pull request review alike.